Once unlinked, a sign-in connection (the lasting link between an app and a Claude account, in the beta for signing in with Claude) does not come back. Linking again requires the user to sign in and approve offline access, and the result is a new connection. The `sub` claim from the user's ID token keeps its value, and the user is not blocked. An app that has to refuse further sign-ins from that person blocks the `sub` in its own code.